**Q: Three quick ones on skill usage filters: can I select by how a skill is shared, does capitalization of the name matter, and how do I identify a person?**

All three are `filter[]` dimensions on the Claude API's beta endpoint `GET /v1/organizations/analytics/skills`, which needs a Claude Enterprise plan and the `read:analytics` scope.

For sharing, `share_status` takes `organization`, `private` or `public`. For names, `skill_name` matches case-insensitively, so capitalization makes no difference. For people, `user_id` takes a tagged user id, which has the form `user_...` and is emitted in responses.

```
GET /v1/organizations/analytics/skills?date=2026-03-02&filter[]=share_status:organization
```